Service tiers are Anthropic's way of letting a Claude API application trade off availability, performance and predictable costs. The feature is marked legacy. Three tiers exist. Standard is the default and covers everyday use cases from the pilot stage through scaling. Batch is best for asynchronous workflows that can wait or that benefit from running outside your normal capacity. Priority Tier is restricted to organizations that already hold a capacity commitment, and those commitments can no longer be purchased.